**"Use an existing folder" in Claude Cowork**

"Use an existing folder" is one of the ways to create a project in Claude Cowork. It takes a folder on your computer and makes it context for the new project. Once the folder is selected, you name the project, choose where to save it on the computer, add instructions, and attach any additional files. Click "Create" to begin working in the project.